`npm install @anthropic-ai/sdk @modelcontextprotocol/sdk` sets up a TypeScript project for the client-side MCP helpers. The command installs the Anthropic SDK and the Model Context Protocol (MCP) SDK, and both are required. The helpers convert between MCP types and Claude API types when you manage the MCP client connection yourself, for example with a local stdio server.

```bash
npm install @anthropic-ai/sdk @modelcontextprotocol/sdk
```